A session tool runner does less than the regular tool runner in Anthropic's SDKs. The regular runner handles the agentic loop for the developer: it runs tools when Claude calls them, handles the request/response cycle and manages conversation state. In Managed Agents, the session itself runs the agent loop, so the session tool runner only runs the developer's tools when the session makes custom tool calls. It ships in the Python, TypeScript and Go SDKs. Tool runner support for Managed Agents is in beta for all models, on the Claude API and Claude Platform on AWS.